An executive assistant has set up AI helpers on her laptop that turn out a steady stream of work for the leaders she supports. She has two weeks of leave coming and wonders what happens to that output while her computer is closed.

Cyera's AI leaders raised this question in a Q&A on claude.com. Steve Klementowski, VP of AI, said Claude Cowork is great for being a personal agent. Joe Tustin, Principal Technologist for Applied AI, said different functionality is required for more teamwork, like a team agent. His example was people who support executives: their agents produce a lot of work, and he asked what happens when that person goes on vacation and their laptop isn't open any longer.

Tustin suggested that agents may need a graduation process, moving from one person's use to something the whole business can use without their help.